**Q: How do security worries and cost worries about AI agents change as companies get bigger?**

They move in opposite directions in the 2026 State of AI Agents Report. Security or compliance concerns rose with company size: 36% of startups and small and mid-sized businesses (SMBs) cited them, compared with 40% of mid-market companies and 44% of enterprises. Cost of implementation fell with size, from 48% of startups and SMBs to 43% of mid-market companies and 40% of enterprises. These shares reflect challenges that respondents said their organization had encountered so far or anticipated encountering when deploying AI agents. The report notes that the barriers call for different strategies depending on an organization's size and maturity.